`cache_control` can be sent as an optional top-level body parameter of the Claude Messages API (`POST /v1/messages`), next to fields such as `model` and `messages`. At that level it automatically applies a cache_control marker to the last cacheable block in the request. The parameter belongs to prompt caching, and its value is either a `CacheControlEphemeral` object or `null`.